Reverse order of creation is the rule that the Zoom plugin's Windows Video SDK guide follows for freeing the native objects owned by a C++/CLI wrapper. In practice the event handler pointer goes before the SDK object, and the SDK object gets a `shutdown()` call ahead of `delete`. A null check guards every deletion, and the freed pointer is then assigned `nullptr`. This logic lives in the wrapper's finalizer, `!ManagedWrapper()`.

```cpp
if (m_pHandler) {
    delete m_pHandler;
    m_pHandler = nullptr;
}
if (m_pNative) {
    m_pNative->shutdown();
    delete m_pNative;
    m_pNative = nullptr;
}
```